Tomasz protected his main branch years ago, yet the auto-fix server he just installed refuses to start.

The Sentry autofix server from anthropics/claude-quickstarts requires a GitHub branch ruleset on the default branch, and a classic branch protection rule does not pass. The classic rule exempts repository admins unless "Do not allow bypassing the above settings" is ticked, and the server's token usually belongs to an admin.

To fix it, Tomasz opens Settings > Rules > Rulesets > New branch ruleset in the repository and:

1. targets the default branch
2. enables "Require a pull request before merging" and "Block force pushes"
3. sets enforcement to Active
4. leaves the bypass list empty

If his GitHub plan doesn't offer rulesets on a private repository, the demo repository can be made public instead.